**Reviewing a colleague's pull request that creates our EFS workspace through the Admin API. What should I look for in the request?**

Check three fields in the request that creates the Enterprise Frontier Safeguards (EFS) workspace on Claude Platform:

- `safeguards_storage` is set to your company's bucket.
- `transcripts_storage` is set to that same bucket.
- `external_key_id` is set if you use a customer-managed key, which is optional.

Flag the change if the two storage fields name different buckets, because Transcripts (readable copies of prompts and responses) and Safety Cases might then not arrive. Give the key a second look too. Attaching a customer-managed key is permanent, so confirm that it's the right one before the code runs.